`disableNonessentialServices`, a setting for third-party (3P) deployments of Claude Desktop, gained an extra effect on Linux in v2.19675.0 (2026-10-01): it began skipping the spellcheck dictionary download and turning spellcheck off. The same release added that Linux dictionary download to the Egress Requirements list, so administrators of 3P deployments can see it among the app's outbound network needs.